Startup of the reference custom tool loop, the TypeScript client loop that answers tool calls in a Claude Managed Agents session (beta, `client.beta.sessions`), begins with a read of the session's event history. If the last turn recorded there is over, the loop ends at once. That check sets the order of operations for your client: send the `user.message` event that gives the agent its work, and only then start the loop. A loop that is started first can look at a turn that already finished and exit before the new message arrives.